A hotel group's only programmer has been asked for an automated assistant in Zoom that front-desk staff can message and click through. She has never built one and wants an order of work.

She can follow the Chatbot API path in the Zoom Team Chat skill (`build-zoom-team-chat-app`), which ships in the partner-built Zoom plugin in anthropics/knowledge-work-plugins. That API sends messages under the bot's own identity, and the path for interactive bots has five steps:

1. Confirm that the Chatbot API is the right choice (`concepts/api-selection.md`).
2. Get credentials, including the Bot JID, the bot's identifier (`concepts/environment-setup.md`).
3. Understand webhook events (`concepts/webhooks.md`).
4. Build a first bot (`examples/chatbot-setup.md`).
5. Use message cards to create rich messages (`references/message-cards.md`).

Webhooks come before the build because a user's action reaches the bot as a webhook, and the setup example is a complete chatbot with webhooks.